The MCP Server Card Working Group is a Working Group of the Model Context Protocol (MCP) community. Its mission has two parts. The first is to define mechanisms that let MCP servers be discovered and used more easily through common discovery mechanisms. The second is to offer guidance on how that work relates to the wider AI standardization efforts concerned with discovery.